**Labeling telemetry and setting newer Claude Desktop policy through the gateway**

To attach fixed labels to the telemetry that Claude Desktop and `/login` sessions produce, an operator of the Claude apps gateway uses the config option `telemetry.resource_attributes`, which arrived in Claude Code 2.1.281. An operator who needs newer Claude Desktop keys in gateway policy got support for them in the same release. Those keys go in `desktop` policy blocks, and the supported ones include `disableBypassPermissionsMode` and `blockReadsOutsideWorkingDirectories`.